**Q: New to worktrees in Claude Code. A command got refused and the text mentions a "shared checkout". What is that, and which commands get checked?**

"Shared checkout" is the refusal message's name for your main checkout. When a Claude Code session is isolated in a worktree, the worktree isolation checks can refuse Bash, PowerShell, or Monitor commands that Claude runs. You can recognize the refusal by the wording `is isolated in the worktree <path>, but`, which is followed by the reason. One example starts like this:

```text
This session is isolated in the worktree /path/to/worktree, but this command runs git outside it, in the shared checkout or another worktree (/path/to/main-checkout).
```

Read the part after "but" to learn why that particular command was stopped.